Jonas has lookup code scattered across five files of his clinic-scheduling prototype, and some functions return dicts while others return text. Adding a new action means touching several places.

When Claude calls custom tools through the Claude API, a single client-side dispatcher keeps this tidy. Client-side means that the developer's own code runs the call. The Claude Cookbook's Cost Optimization example uses one Python function, `execute_tool(name, args)`, which branches on the tool name and always returns a string, either JSON from `json.dumps` or plain text. A shortened version:

```python
import json

def execute_tool(name, args):
    if name in TERMINAL:
        return json.dumps({"recorded": name, **args})
    if name == "read_manual":
        return _manual_section(args.get("section", ""))
    return json.dumps({"tool": name, "args": args, "result": "ok"})
```

`TERMINAL` holds the names of the tools that record a final decision, and those return `{"recorded": name, **args}`. The helper `_manual_section` returns plain manual text.